Yusuf's deployment agent tightens its rules after reading an outside ticket, then later gains access to one more directory. Soon after the second change, the stricter rules are gone.

Both changes went through `applyFlagSettings()`, the TypeScript Agent SDK's `Query` method for updating a running session's settings. Successive calls shallow-merge top-level keys, so a second call containing `permissions` replaces the entire `permissions` object from the prior call rather than deep-merging into it.

```typescript
await q.applyFlagSettings({ permissions: strictRules });
// Replaces strictRules entirely
await q.applyFlagSettings({ permissions: extraDirectory });
// Sends both in one object
await q.applyFlagSettings({ permissions: { ...strictRules, ...extraDirectory } });
```

`strictRules` and `extraDirectory` are his own objects. Yusuf needs to keep the complete `permissions` value in his application and send all of it each time. The method requires streaming input mode and has no Python SDK equivalent.